# Worked example: pointing Claude Code at one Amazon Bedrock model in PowerShell

Priya's team uses Claude Code through Amazon Bedrock on PowerShell and wants sessions to run on Sonnet 4.6.

She begins with an inference profile ID in `ANTHROPIC_MODEL`:

```powershell
$env:CLAUDE_CODE_USE_BEDROCK = "1"
$env:ANTHROPIC_MODEL = "us.anthropic.claude-sonnet-4-6"
```

The `us.` at the front is a cross-region inference profile prefix. A team on another region prefix would substitute its own, and a team in an AWS GovCloud region would write `us-gov.` there.

Later the team creates an application inference profile. `ANTHROPIC_MODEL` accepts its ARN as well, so only the value changes:

```powershell
$env:ANTHROPIC_MODEL = "arn:aws:bedrock:us-east-2:your-account-id:application-inference-profile/your-model-id"
```

Selecting the primary model this way also decides where background tasks, such as session title generation, run: they use the selected model. Priya would get the same effect from `--model` or the `model` setting, or from `ANTHROPIC_DEFAULT_MODEL` when the session starts on the model set there.

Prompt caching comes next. Two optional variables adjust it:

```powershell
# $env:DISABLE_PROMPT_CACHING = "1"
# $env:ENABLE_PROMPT_CACHING_1H = "1"
```

The first disables caching. The second asks for a cache lifetime (TTL) of 1 hour where the default is 5 minutes, at a higher billing rate. She leaves both commented out.

During testing, her cache token counts stay at zero. Not every Amazon Bedrock region necessarily offers prompt caching, so she checks the Amazon Bedrock documentation for its supported models, regions and limits.